**Q: I'm new to reportlab and the table styling tuples confuse me. I figured `(0, 0), (-1, 0)` is the header row and `(0, 1), (-1, -1)` is everything under it. Did I get that right?**

Yes. A reportlab table is styled with `table.setStyle(TableStyle([...]))`, and every entry in that list is a tuple holding a command, a start cell, an end cell and then the values the command needs. The example in REFERENCE.md of the pdf skill in Anthropic's anthropics/skills repository, built on sample sales data, uses three ranges. `(0, 0), (-1, 0)` styles the header row, `(0, 1), (-1, -1)` styles the body rows, and `(0, 0), (-1, -1)` covers the whole table. One entry for each range looks like this:

```python
table.setStyle(TableStyle([
    ('BACKGROUND', (0, 0), (-1, 0), colors.grey),
    ('BACKGROUND', (0, 1), (-1, -1), colors.beige),
    ('ALIGN', (0, 0), (-1, -1), 'CENTER')
]))
```